Once a client has launched a server as a subprocess, that server already has code execution on your machine, so a transport has no boundary left to enforce between the two processes. This is the situation with stdio, the Model Context Protocol (MCP) transport that carries traffic over stdin and stdout and that most local servers rely on. Both sides hold identical privileges in a single trust domain. MCP and its SDKs deliberately offer no defense of either peer against the other, so stdio should never be counted as sandboxing.